Whether a company builds on AWS, Google Cloud or Microsoft Foundry, it has a route to Anthropic's legacy Fable model. On AWS the options are Amazon Bedrock, Amazon Bedrock (bedrock-runtime) and Claude Platform on AWS. Claude Models on Google Cloud comes in a Google managed form and an Anthropic managed form. Adding Microsoft Foundry and the Claude API brings the total to seven platforms, and all of them offer Claude Fable 5.